In the first month alone, 43 outdated code examples were identified and fixed, one enterprise customer reported in an Anthropic case study. The fixes came from a system that watches code repositories for drift, meaning mismatches such as docs that still cite the old version of a changed API endpoint, and automatically generates pull requests when it finds them. That system is the automated documentation maintenance agent that Mintlify built with Claude.